**Who moves a Claude Tag channel onto a limited-access runner pool**

Some self-hosted runner pools, where Claude Tag sessions can run, are open to only part of an organization's membership. Placing a Slack channel or workspace on such a pool is done by an organization owner in claude.ai, and so is taking it off again. Developers using the Claude Tag API (beta, Claude Enterprise only) have to route these changes to an owner. Claude Tag's term for a pool of this kind is a restricted pool.